Where should the definition of a Managed Agents agent or environment live? Agents are persistent and referenced by ID, and the preferred home for both kinds of definition is a set of files under version control. Creating them from SDK code, such as C#, is the fallback: run the creation during setup and save the resulting IDs for later use. For the file-based route, the sync is performed with `ant apply`.